**Setting the percentages aside, what changed day to day for Humach's agents and its clients once Claude was in place?**

According to the Claude customer case study on Humach, human agents resolve customer issues faster and more accurately because Claude quickly summarizes relevant information and offers context-aware suggestions. The study says this reduces repetitive tasks and lets agents focus on complex, high-value interactions. For Humach's clients, the AI-powered platform provides self-service knowledge, so users can find answers without having to speak to a live agent.